A setup ticket at a shipbuilder lists "bring our own encryption key" as a mandatory step for safeguarding the internal Claude weld-spec assistant. The developer asks whether it is really required and who would do it.

For Enterprise Frontier Safeguards (EFS), in beta on Claude Platform, a customer-managed key is optional, so the ticket can mark it as a decision. Three things weigh on that decision. Attaching the key is permanent. It can permanently turn on Access Transparency, which records access by Anthropic personnel to the data that it covers. It also turns off some features, so the developer should check which ones the assistant depends on beforehand.

If the shipbuilder goes ahead, an Organization Admin attaches the key in the Claude Console.